Each `slack_workspace` object in the Claude Tag API (beta, Claude Enterprise only; it manages Claude in Slack) carries two identifiers: an API `id` prefixed `slws_`, and Slack's own ID, such as `T01ABCD2EFG`, under `slack.workspace_id`. The Python SDK's list call returns these objects for connected workspaces. The client reads its key from `ANTHROPIC_API_KEY`, and looping over the result fetches further pages automatically.

```python
client = anthropic.Anthropic()

workspaces = client.beta.organization.claude_tag.slack_workspaces.list()

for workspace in workspaces:
    print(f"{workspace.id}: {workspace.slack.workspace_id}")
```